Because the user does their labeling in the "Contacts" tab, that sheet should come first and be active as soon as the workbook opens. Readability is handled by auto-fitting column widths, and every tab gets a bold header row. Dollar amounts carry no $ character inside the cell; the USD columns hold numbers styled with Excel number formatting. These rules govern the file exported by tres-export-3rd-party-contacts, a skill in the TRES Finance plugin for Claude Code.